`claude-fable-5-2`, the model ID of Claude Fable 5.2, comes with a recommended default for new Claude API code: include the server-side `fallbacks` parameter. The parameter belongs on the beta messages call, goes with the beta header `server-side-fallback-2026-07-01`, and uses `claude-opus-4-8` as the fallback model. Leaving it out means a refused request just stops. In the Anthropic PHP SDK the call looks like this:

```php
$message = $client->beta->messages->create(
    model: 'claude-fable-5-2',
    maxTokens: 16000,
    messages: [['role' => 'user', 'content' => 'Summarize the key points']],
    fallbacks: [['model' => 'claude-opus-4-8']],
    betas: ['server-side-fallback-2026-07-01'],
);
```